Three in-house functions back the agent in a school library's catalog assistant, and for each one the developer catches the request, executes it, posts the answer and handles dropped connections. She would like to delete that code, and wonders how much of her listener can go with it.

The session tool runner for Claude Managed Agents, `client.beta.sessions.events.toolRunner` in the Anthropic TypeScript SDK's beta namespace, takes over part of it. It runs allowed custom tool calls (calls to functions the developer supplies), sends their results and reconnects.

Two jobs stay with her. The runner doesn't send tool confirmations, and it doesn't show the agent's messages. It is therefore meant to run beside her own event loop, which still reads `agent.message` events and answers paused calls with `user.tool_confirmation`. She should also install the latest SDK, since an older runner can run a call that was denied.